Logs from a hiking trail description service show a few Claude calls served outside the team's chosen US setting. The workspace was switched to prefer the US last month, yet one intern's script names a different location and succeeds.

The team changed `default_inference_geo`, which is only a fallback. It applies when a request omits `inference_geo` (a parameter of Claude 4.6 and later models), and a request can override it with any other allowed geo. The script sends `"global"`, and the workspace still allows that value.

The workspace setting that restricts choices is `allowed_inference_geos`. When it contains only `"us"`, the Claude API answers a request for `"global"` with a 400 error. The default must itself be one of the allowed geos, so `default_inference_geo` has to be `"us"` in that setup. Both settings can be changed in the Claude Console or with the Admin API.